Lawtern, a Claude marketplace plugin for Polish and EU law, includes eight skills with Polish names: asystent, orzecznictwo, podmioty, pytanie-prawne, redakcja, spory, terminy and umowy. They accompany the Lawtern connector, which connects to mcp.lawtern.com. The plugin's listing states that answers are informational in character and do not constitute legal advice.